You add a package to your environment's startup commands, return to an idle Claude Code cloud session, and the package is missing. In Anthropic-hosted environments this is expected: restoring an idle VM skips the setup script, the Bash script that runs before Claude Code launches. Existing sessions see the edited script only after a reclaimed VM is rebuilt. Starting a fresh session, or running the commands directly in the current one, applies the change right away.